A software company has ended up with Claude in two places: the product group has a Team plan and the developers have a Claude Console organization. Tomás, the systems administrator, wants everyone logging in with company credentials and is tempted to start clicking through settings immediately.

Single sign-on (SSO) is the right feature, and it is available for Team plans, Enterprise plans and Console organizations. Some groundwork comes first, though. Before setup, an organization should understand parent organizations (more than one Claude or Console organization can be connected to a "parent org"), determine which setup path applies, and complete any prerequisite steps such as merging organizations.

Anthropic's Help Center guide "Important considerations before enabling single sign-on (SSO) and JIT/SCIM provisioning" covers these points. Tomás reads it and settles whether a merge is needed before verifying any domain.